**I asked Claude Tag in a channel to fix a failing deploy test. Will the pull request have my name on it? I assumed it posts and commits on behalf of whoever tagged it.**

Your name won't appear as the author. Claude Tag has its own accounts in the systems it works in, and the actions it takes from a Slack channel are attributed to those accounts. A pull request it opens lists the Claude GitHub App as its author, and the messages it posts in Slack come from the Claude app. Tagging Claude starts the task, but it doesn't make you the identity behind the output. An organization Owner provisions these accounts when setting up Claude's identity.